The Helm version of the forward proxy check for a Claude Enterprise MCP tunnel has a waiting step and a per-pod step. First let the rollout end, and confirm that this list contains no old pod:

```bash
kubectl -n mcp-tunnel get pods -l app.kubernetes.io/component=gateway
```

Next, run `doctor`, which shows how the tunnel client connects to Anthropic, once for every pod in the list, with the pod's name in place of `<pod>`:

```bash
kubectl -n mcp-tunnel exec <pod> -c tunnel-client -- \
  /tunnel-client doctor --config /etc/tunnel-client/config/tunnel-client-config.yaml
```

An install with another name uses that name wherever `mcp-tunnel` appears.